On her second day at an accounting firm, Hannah hears colleagues typing a slash command in Claude that runs the firm's month-end process. She asks a coworker to email her the setup so she can add it to her account the way she added a personal tool at home.

The command belongs to a Claude plugin, a packaged set of files that teaches Claude a workflow, and this one is distributed by her organization. Organization-distributed plugins don't follow the same path as plugins an individual adds on the web or in Claude Desktop and saves to a personal account. They usually come from a private marketplace that the organization's admin manages. Hannah's admin is therefore the person to ask: the admin either makes the plugin available for people to install or has it installed by default.